**After verifying a Claude Managed Agents webhook in Java, do I still parse the JSON myself? And what tells me that verification failed, a boolean?**

One call covers verification and parsing, and failure arrives as an exception. `client.beta().webhooks().unwrap(...)` checks the signature and the timestamp, then returns the parsed event. If it can't, it throws `AnthropicWebhookException`.

```java
var client = AnthropicOkHttpClient.fromEnv();

var webhookEvent = client.beta().webhooks().unwrap(UnwrapWebhookParams.builder()
    .body(rawBody)
    .headers(Headers.builder().putAll(requestHeaders).build())
    .build());
```

No secret appears in this code because a client built with `fromEnv()` reads it from the `ANTHROPIC_WEBHOOK_SIGNING_KEY` environment variable. Here `rawBody` is the request body as received, and `requestHeaders` is a `Map<String, List<String>>`.